Scenario planning in the `creating-financial-models` skill, found in Anthropic's claude-cookbooks repository, builds best, base and worst case scenarios. Its inputs are scenario definitions and assumptions, probability weights for the scenarios, and the key performance indicators to track. Its outputs are a scenario comparison table, probability-weighted expected values, a decision tree visualization and risk-return profiles.